A nurse moving to Nantes for a new post wants a newly built flat, but she has little time between shifts to visit one developer's website after another. She would like to narrow the choices, see which homes are still on offer, and have someone phone her.

M2Immo, a plugin listed in the Claude marketplace, is made for this kind of search. It searches and compares new-build homes and land in France, drawing on the offers of M2's partner developers. With it she can filter the results, compare them, check availability and request a callback. Its listing at claude.com/marketplace/plugins/m2immoneuf has an "Add to Claude" button. Because the offers come from M2's partner developers, the search covers those developers' homes and plots.